Volunteers at a food bank dictate donation notes, and a small app turns them into inventory rows with Claude Haiku 5.5 on the Claude API. The maintainer wants the API itself to pass an occasional declined note to a second model.

That handoff is server-side fallback, controlled by the `fallbacks` field, and Claude Haiku 5.5 doesn't have it. No model is a permitted fallback model for Claude Haiku 5.5, so neither form of the field helps. Sending `fallbacks: "default"` changes nothing for a declined request, which stays declined. Sending an explicit list of models returns a 400 error.

The maintainer should leave `fallbacks` out of Claude Haiku 5.5 requests and write the retry in the app's own code. A retry that carries no credit token can go to any model.